Nadia builds the booking site for a small community theatre. She has a few Python functions that she would like Claude to call, and she wants to begin with something trivial: saying hello to a patron by name.

The Python Agent SDK (`claude_agent_sdk`) handles this with `tool()`, its decorator for defining MCP tools. She supplies a unique name, a human-readable description and an input schema. `tool()` returns a decorator that wraps her async function and produces an `SdkMcpTool` instance.

```python
from claude_agent_sdk import tool
from typing import Any


@tool("greet", "Greet a user", {"name": str})
async def greet(args: dict[str, Any]) -> dict[str, Any]:
    return {"content": [{"type": "text", "text": f"Hello, {args['name']}!"}]}
```

Her handler receives its inputs in one `args` dict, so the patron's name is `args['name']`. It returns a dict whose `content` key holds a list, here a single text item.